"Keep an agent inside its context window" is the fourth and last module of the Claude Academy course "Give Claude the right context". Three lessons make it up: "Use tokens efficiently so your AI agent can finish long tasks", "Use server-side compaction to keep your AI agent working on long tasks", and "Use the memory tool to save details your AI agent needs later". The memory tool lesson comes immediately before the course quiz.